After its markdown table, the `/claim-chart` skill in Anthropic's claude-for-legal repository calls for five further items in order. First come defenses and thresholds: invalidity, indirect and willfulness flags in patent mode, or affirmative-defense flags and pre-pleading Iqbal/Twombly flags in civil mode. Second is the gap list (civil) or needs-evidence list (patent), marked as the priority output. A "what cuts which way" summary of the strongest and weakest elements follows, then a conclusion line and a citation-verification note.